**From experience, cloud-hosted access tends to get a reduced feature set. Should I expect a narrower model list or weaker status for Claude's fine-grained tool streaming on some clouds?**

Not for this feature. Fine-grained tool streaming, which forwards tool input without server-side buffering or JSON validation when a user-defined tool sets `eager_input_streaming` to `true` on a streaming request, has identical support on each listed platform: the Messages API status is Available, and it covers all models.

That applies to the Claude API and to Microsoft Foundry. On AWS, it applies to Amazon Bedrock, Amazon Bedrock (bedrock-runtime) and Claude Platform on AWS. For Claude Models on Google Cloud, the Anthropic managed and Google managed offerings both have it. None of these seven lists a smaller set of models or a different status.